An elevator-maintenance software firm wrote its security checklist back when only its agents' tools ran in-house. Several rows say "handled by Anthropic." The firm now plans to run the agent API and agent loop itself as well.

That plan is self-hosted Claude Managed Agents, and those rows need a new owner. The security model for self-hosted sandboxes, the option where you host only the workspaces that tools run in, still applies with two differences. First, whatever it assigns to Anthropic becomes your responsibility. This includes securing the server, hosting memory stores, and detecting unusual usage.

Second, the separation advice changes. The sandbox model suggests a separate workspace and environment for each trust boundary. With self-hosted Managed Agents, each trust level needs its own deployment, meaning its own server or servers, database, and sandboxes. An agent for in-house mechanics and a less trusted one for outside contractors would therefore run in two deployments.